**`thinking` left out of a `fallbacks` entry**

`thinking` on a Claude Messages API `fallbacks` entry is the thinking configuration for that substitute model's attempt. With the `server-side-fallback-2026-07-01` beta header, an entry that leaves it out uses the request's `thinking` when the fallback model supports that thinking `type`. If the request's type is `between_tools` and the fallback model doesn't support it, the attempt uses `disabled`, provided the model supports `disabled`.

```json
{
  "thinking": {"type": "between_tools"},
  "fallbacks": [{"model": "<substitute model>"}]
}
```